**Where the SKILL.md file belongs in a plugin**

*Can I drop `my-skill.md` straight into my Claude Code plugin's `skills/` folder?*

That isn't the layout `skills/` uses. In a Claude Code plugin, every Agent Skill under `skills/` gets its own subdirectory containing a file named `SKILL.md`. For a skill called `my-skill`, the file is `skills/my-skill/SKILL.md`, and a second skill needs a second subdirectory with its own `SKILL.md`. Flat Markdown files are the format of the plugin's `commands/` directory. If a plugin skill isn't working after you load the plugin through the Agent SDK, verify this structure, and confirm that the skill appears with its plugin prefix in the `skills` list of the init message.